Two sales trainers compare notes. Claude remembers Hana's preferred slide format in any chat she opens, while Owen has to paste the same preferences at the top of each standalone conversation. Both use Claude Desktop on third-party (3P).

The version is the first thing to check. In Claude Desktop 20.3155.0 or later, Claude can read and update memory, its saved notes, in Chat. It uses the user's memory in a conversation outside a project, and the project's memory in a conversation inside a project. Before 20.3155.0, Claude uses memory only in conversations inside a project. Claude for Government also limits memory to conversations inside a project.

If Owen runs an older version, he can update to 20.3155.0 or later, or hold the conversations inside a project. On Claude for Government, only the project route works.